# Decision guide: credentials for Claude Platform administration

Several changes from December 8 and 9, 2026, affect which credential an administrative script should hold. Start from the task.

**Administering several organizations under one parent.** Create an Admin API key at admin.claude.com. This option belongs to Centralized Management, which is out of beta, and it opens once the parent organization is enrolled and includes a Claude Enterprise organization. A new key made in claude.ai or the Claude Console covers one organization. Keys you already have retain their access.

**Modifying a telemetry destination, where OpenTelemetry data is exported.** A Claude Console API key can view and test a destination and nothing more, even when it is an Admin API key. To add, change, disable, or delete one, work in the Console, sign in to the `ant` CLI as an admin, or use a service account's `org:admin` token. Keep `ANTHROPIC_API_KEY` unset for the sign-in and token routes.

**Reading connectors and connector requests.** A Compliance Access Key with the `read:compliance_org_data` scope can read both through the Admin API's Connectors API, in beta for Claude Enterprise organizations.

**Watching sign-ins with an organization-restricted key.** A Compliance API key restricted to one organization now returns sign-ins, sign-outs, and changes to the parent organization's security settings from the Activity Feed. The change reaches parent organizations gradually. A parent organization key returns what it did before.

**Reading or replacing an IP allowlist.** The Admin API does both, in beta, for a Claude Console or Claude Enterprise (claude.ai) organization. The guide "Manage the IP allowlist with the Admin API" lists the credentials, the beta header, and the limits.